**Which MCP tunnel container reads the connect token**

The connect token that an Owner creates for a Claude Enterprise MCP tunnel is kept on the Docker Compose host at `./data/connect-token`. One service mounts that file read-only at `/etc/tunnel-client/connect-token`. The same service mounts `./config/tunnel-client.yaml` read-only, gets `TUNNEL_ID` as an environment variable, and starts the `TUNNEL_CLIENT_IMAGE` image with this command:

```text
connect --config=/etc/tunnel-client/config.yaml
```

In `docker-compose.yaml`, it appears under the name `tunnel-client`.